**How noisy is a pass rate on 25 held-out cases? Should I add cases or rerun them?**

For a binary pass-rate eval of a Claude-powered app, the half-width of the 95% confidence interval is roughly:

```
1/sqrt(n·reps)
```

Here `n` is the number of test cases and `reps` is how many times each prompt is run. With 25 test cases at 2 reps that is about ±14 points, and with 50 cases at 2 reps it is about ±10. Since the estimate depends on the product of the two, test-set size and reps are two knobs on the same dial. Compute the figure for your own set before choosing a split and a rep count.